**Fork** is a menu action at claude.ai/code for Claude Code Remote Control sessions, which are sessions that run on your own machine and that you reach from a browser or phone. Open the session and select **Fork** in its menu, or fork from an earlier message in the transcript. A new session appears in your session list and carries the conversation on from that point, while the original session continues uninterrupted. Your machine needs Claude Code v2.1.277 or later. Some sessions can't be forked, such as those hosted by the VS Code extension.